**Q: Got a review item back. Where's the actual prompt and reply?**

Look under `details.content`. In a Get Review Item response (beta Compliance API, `GET /v1/compliance/review/items/{item_id}`) for a flagged message, `details` has `"type": "message"` and holds `content`, `content_unavailable_reason`, `message_id` and `model`. When `content` is set, it has `"type": "create_message"` and carries the stored `request` and `response`, both without thinking blocks or unpublished fields.

`content` can be null. In that case `content_unavailable_reason` explains why: `not_captured` means no copy was stored, and `stored_copy_unavailable` means a copy was stored and can't be returned. For a user's message from an Anthropic app such as Claude Code, `system` in the request is a placeholder.